**Promoting a teammate to developer from a script**

To give a colleague the `developer` role in a Claude Console organization, first find their user record by email address, then update the role using the record's ID. If the search comes back empty, the invite may still be pending, since people appear as users only once they accept; the script should skip the promotion in that case. With an admin credential, the Anthropic Python SDK (version 1.1.0 or later) does this through the Admin API calls `users.list()` and `users.update()` under `client.beta.organization`.

```python
teammate = next(iter(client.beta.organization.users.list(email=INVITE_EMAIL)), None)
if teammate is None:
    print(f"{INVITE_EMAIL} hasn't accepted yet, nothing to promote")
else:
    client.beta.organization.users.update(teammate.id, role="developer")
```